`evaluated_permission: ask` marks a Claude Managed Agents tool call that is paused until it is confirmed. In a scheduled session no client is streaming, so the call would wait indefinitely. The remedy is a handler for the `session.status_idled` webhook, whose URL the user registers in Console. It lists the session's events and sends `user.tool_confirmation` for each paused call, denying unless the user has given a rule. With async tools the webhook might not come, so the app also lists events of `running` sessions on a timer and answers each call once.